`deletion_protection` is an optional Boolean argument of the `anthropic_skill` resource in the Anthropic Terraform provider. It controls whether Terraform refuses to destroy or replace the Claude skill, either of which deletes it. The default is `true`. Destroying or replacing the skill requires setting the argument to `false` and applying that change first:

```terraform
deletion_protection = false
```